**Asking for consent before an MCP client shares folders**

Before a Model Context Protocol (MCP) client reveals filesystem locations to a server, the user SHOULD be asked for consent and each location SHOULD be checked for accessibility. The client is also expected, at the same SHOULD level, to give users a clear interface for managing those locations and to watch for changes to them. These four practices are the client implementation guidelines for Roots, a feature that has been deprecated since protocol version `2026-07-28`.